**`content.stream_to_file(file.id)` (Python)**

`content.stream_to_file(file.id)` writes a downloaded agent output to disk with the file's ID as its local name. The ID is used because file names from a self-hosted Claude Managed Agents session can repeat. In the Python SDK, `content` comes from the streaming download call of the preview Files API, and `file` is a downloadable entry in the session's file list:

```python
betas = ["managed-agents-2026-04-01", "self-hosted-files-2026-12-09"]

with client.beta.files.with_streaming_response.download(
    file.id, betas=betas
) as content:
    content.stream_to_file(file.id)
```